**Q: I'm wrapping my diagnostics subagent as a tool, following Anthropic's single-agent-loop-kit, and I planned to call it `call_diagnostics_agent`. That seems clearest, right?**

Step 4 of the kit's skill uses that very name as the one to avoid. Name the tool for what it does, such as `diagnose_device`, and describe when to use it. Fill in `templates/tool_spec.md` for the tool first. One part departs from that template: under "Returns", this tool hands back a conclusion with its evidence, in the kit's shared subagent response shape, and not raw data. As for behaviour, the tool that replaces the handoff runs the subagent in a fresh context with one brief, and it returns when the subagent is done.